An export made ahead of deletion is what preserves Claude Enterprise content. After a retention policy removes something, a user deletes chat content in claude.ai, a cloud-run remote session is deleted, or an API call hard-deletes an item, no request restores it. A pipeline that needs to retain such material therefore pulls it early, because deleted content is not recoverable through the Compliance API.